An engineer maintains a support agent for a ski-rental shop, and the agent asks a second model for guidance on hard questions. She needs to change that second model and has started copying every nested setting into her update by hand, afraid that something will get wiped.

Claude Managed Agents (beta) calls the consulted model the advisor and configures it in the agent's `multiagent` block. She retrieves the agent first and reads the block's type. Hers is `multiagent_20261001`, so the copying is unnecessary: the update needs just two things from the block, its `type` and its `advisor` setting with the new model. All of the block's remaining settings stay as they were.

This shortcut is specific to `multiagent_20261001`. A block of type `coordinator` has to be sent whole, since omitted settings there fall back to defaults. The new advisor must also form a valid pair with the agent's model, or the API returns a 400 error.